Overnight, a laundry pickup service's dispatch bot made the same failing driver lookup again and again. The bot runs `claude-opus-5-6` through the Claude API, and its hand-written loop keeps going for as long as the response's `stop_reason` is `tool_use`.

The loop is missing a ceiling. When code reports a failed client tool (a tool the application runs itself) by sending a `tool_result` block with `is_error` set to `true`, Claude might answer with a fresh `tool_use` block that calls the same tool once more. If the driver database is still down, the code reports another error and the cycle can repeat.

The fix is to limit how many retries the loop allows. The developer counts the repeated calls that follow an error result and stops the loop once the count reaches a chosen maximum. Within that limit, every `tool_use` block still gets its `tool_result`, even when the tool failed.